`anthropic-efs-${RoleDigest}-read` is the read role in Anthropic's Enterprise Frontier Safeguards (EFS) CloudFormation template for a customer-held S3 bucket; RoleDigest is the stack's 20-character role-name parameter. It reads with `s3:GetObject` and `s3:GetObjectVersion`, and lists with `s3:ListBucket` and `s3:ListBucketVersions`, only in `slab/`, `media/`, `slab-manifest/` and their `safeguards-data/` counterparts. Its one KMS permission is `kms:Decrypt` on the bucket key. Listing is restricted like this:

```yaml
Condition:
  StringLike:
    s3:prefix: ["slab/*", "safeguards-data/slab/*", "media/*", "safeguards-data/media/*", "slab-manifest/*", "safeguards-data/slab-manifest/*"]
```